**Experienced dev here: is there any downside to growing the group size when Claude moderates several messages in one prompt, or is it pure savings?**

There is a possible downside. In batch content moderation on the Claude API, where one prompt carries many user messages and Claude reports the ones that violate your unsafe categories, batch size trades cost against quality. Larger batches can lower costs, but they might also bring a slight decrease in quality. Finding the best size for your specific needs might take some experimentation, so try several sizes on your own content and compare the results. While testing, remember that longer responses might require a higher `max_tokens` value in the API call.